A multi-tool workflow that has to run on the Claude API today and on Claude Platform on AWS, Claude Models on Google Cloud (Anthropic managed), or Microsoft Foundry (hosted on Anthropic) later needs a model listed everywhere. For programmatic tool calling in the Messages API, where Claude's code makes the tool calls inside a container, three models of the Fable family meet that condition. They are Claude Fable 5, Claude Fable 5.1, and Claude Fable 5.2.